`allowedChannelPlugins` and `appendPlugins` are Claude Code settings in the plugins and skills group. `allowedChannelPlugins` replaces the default allowlist of channel plugins that can push messages, and it goes only in managed settings, which an organization deploys. `appendPlugins` runs the organization's mods after every mod a user installs, and it goes in user settings (`~/.claude/settings.json`) or managed settings.